**Host-required authorization in Zoom Apps**

Host-required authorization means that a Zoom meeting host requires all participants to authorize a Zoom App before using it. According to the Zoom plugin's guest mode example in Anthropic's `knowledge-work-plugins` repository, it is configured in the Marketplace app settings under the "Guest Mode" feature. When it is enabled, unauthenticated users (external guests with no Zoom account) and authenticated users (Zoom users who haven't authorized the app) see the authorization prompt immediately.